An Etsy seller getting ready for a US holiday faces three questions: when preparation should begin, which existing listings suit the occasion, and which tags need changing before and after. The Claude marketplace lists a plugin that says it addresses all three for Christmas, Valentine's Day, Mother's Day, Halloween and other US holidays. That plugin is called Seasonal Planner for Etsy.